**Why an edited system prompt seems ignored after resuming**

A developer using the Claude Agent SDK for Python changes the custom prompt or the `append` text of the `claude_code` preset, resumes a session, and sees no difference. The cause is the default behavior in which Claude Code records the system prompt built for the first request and keeps using that copy, resumed sessions included. Compacting the session or starting a new one picks up the new wording. This recording is governed by the `snapshot` key, which needs CLI 2.1.257 or later. CLI versions earlier than 2.1.265 recorded `append` or custom prompts only with `snapshot` True.